Organizations verified through one of Anthropic's verification programs, the Cyber Verification Program being one example, are the only ones that can use Claude Mythos 5.2 on Claude Platform. Its model ID is `claude-mythos-5-2`. An organization without that verification can find the same capabilities in Claude Fable 5.2 (`claude-fable-5-2`), a model that all customers can use.